**Can I dry-run our GitHub plugin marketplace before hooking it up to claude.ai?**

Yes. The Plugins API, which is available to Claude Enterprise organizations, has an endpoint for this called Validate Plugin Marketplace Repository:

```
POST /v1/organizations/plugin_marketplaces/validate_repository
```

You give it the URL of a public GitHub repository, and it checks whether the plugin marketplace in that repository would synchronize into claude.ai. The check doesn't connect the marketplace and doesn't store it, so you can run it before committing to anything. If what you have is a `.zip` of the marketplace directory rather than a repository, use the sibling endpoint, Validate Plugin Marketplace Archive.